**Automatic compaction in plan mode, Claude Code 2.1.326**

Automatic compaction in Claude Code's plan mode changed which model it runs on in version 2.1.326. It now uses the model that is answering the user. Anthropic's changelog gives the example of Opus when the `opusplan` setting is chosen, and it warns that compaction can cost more as a result of the change.